# Worked Example: An Approval Bot for Zoom Team Chat

Suppose a team wants a Zoom bot that posts approval requests and lets a colleague approve one with a click. The `build-zoom-team-chat-app` skill, from the partner-built Zoom plugin in the anthropics/knowledge-work-plugins repository, supplies the pieces.

**Pick the API.** The skill lists button actions as an interactive feature of the Chatbot API, together with form submissions, slash commands (custom commands) and dropdown selects (channel/member pickers). Since this bot must handle button clicks, the Chatbot API, which sends messages under a bot identity, is the fit.

**Follow the setup path.** The Chatbot API quick start runs through five steps. The developer confirms the API choice, obtains credentials including the Bot JID (JIDs are identifiers), learns the webhook events, builds a first bot, and then uses message cards for rich messages.

**Lay out the flow.** The skill's approval workflow pattern reads: Request → Send card with buttons → User clicks → Update status → Notify.

**Handle the click.** The click fits the skill's chatbot lifecycle, User Action → Webhook → Process → Response. The skill shows this webhook handler fragment for a button click:

```javascript
// Webhook handler
case 'interactive_message_actions': {
  const { actionItem, toJid, accountId } = payload;
  
  if (actionItem.value === 'approve') {
    await sendChatbotMessage(toJid, accountId, {
      body: [{ type: 'message', text: '✅ Approved!' }]
    });
  }
}
```

Mapped onto the lifecycle, pressing the button is the user action, `interactive_message_actions` is the webhook event, the check on `actionItem.value` is the processing, and the "✅ Approved!" message is the response.